**Q: First time doing performance work on the Claude API. What does "latency" even refer to, and which numbers should I learn?**

Judge latency per completed task, using the wait that your application's users actually feel. Four measures identify where that wait comes from:

- **Time to first token:** how long after sending a request the response starts, even if it starts with thinking.
- **Time to first visible output:** how long until the first text or the start of a tool call arrives.
- **Time to finish:** how long until the response is complete. For an agent, the whole task is the wait that matters.
- **Output speed:** tokens per second between the first token and the last, thinking included.